Contextual BM25 is the hybrid search step in the Claude Cookbook contextual retrieval guide (September 13, 2024). It pairs embedding-based semantic search with BM25, a keyword ranking algorithm, to lower retrieval failures further than contextual embeddings manage alone. Each method covers the other's gap. Semantic search handles conceptual similarity and paraphrases yet can overlook exact keywords. BM25 finds precise terminology, function names and specific phrases, though it has no semantic understanding.